**Q: Shipping a Zoom Team Chat app to production. Where should TLS be handled?**

At a reverse proxy in front of the app. The team-chat skill in the partner-built Zoom plugin, found in Anthropic's knowledge-work-plugins GitHub repository, recommends running production Team Chat and Chatbot integrations behind a reverse proxy that performs TLS termination. A reverse proxy is a server that accepts incoming requests and forwards them to your application, and TLS termination means the encrypted connection ends at that proxy. The skill's deployment guide presents this as part of its recommended production setup, separately from its basic requirement that Zoom be able to reach the webhook endpoint over public HTTPS.